**Troubleshooting: garbled or unfinished streamed text from an old Claude API client**

This entry covers streaming clients written for the initial Claude API version, `2023-01-01`, and later pointed at a newer one. Streaming uses server-sent events (SSE), and version `2023-06-01` introduced a new SSE format.

**Only the last word stays on screen.** The client overwrites its buffer on each event. That suited cumulative completions, where events carried `" Hello"`, then `" Hello my"`, then `" Hello my name"`. Version `2023-06-01` made completions incremental: each event holds just the new piece. The client has to append, as this Python comparison shows:

```python
pieces = [" Hello", " my", " name", " is", " Claude."]

text = ""
for piece in pieces:
    text = piece      # old logic: ends as " Claude."

text = ""
for piece in pieces:
    text += piece     # correct: " Hello my name is Claude."
```

**The handler never fires.** SSE distinguishes named events, which carry an event name, from data-only events, which don't. Since `2023-06-01`, all events are named. A listener built for data-only messages has to be rewritten to dispatch on the event name.

**The client waits for an end marker.** The `data: [DONE]` event was removed in `2023-06-01` as unnecessary. Logic that treats that line as the signal to finish will never see it.

**The parser crashes on an event type it hasn't seen.** This symptom can appear with no version change at all. Within one API version, Anthropic may add variants to enum-like output values, streaming event types included. It may also add optional inputs, add output values, and change the conditions for specific error types. Give the dispatcher a default branch that handles unknown event types without failing.